Reading the logs of a crashed screening server, a developer at a museum ticketing startup notices lone prompt requests arriving roughly once a minute. No employee remembers sending them.

They are recovery probes from Inference hooks, the Claude Enterprise feature that asks an AI security server for verdicts. After sustained server failures trip its circuit breaker and stop enforcement, Anthropic waits 3 minutes and then sends background test requests, at most about once per minute, with no user request involved. A valid verdict, whether allow or deny, resets the breaker and enforcement resumes. Any other outcome leaves the breaker tripped, and the checks continue.

The developer should let the server answer these normally. Because the test request is a prompt, even a server built only for file checks (beta) must respond to it. The probes run only while the Inference hooks settings stay unchanged since the trip.